The Claude marketplace plugin "What If the Stress-Tester Built This," by Lex from SigmaStudioz, gives a plain-verdict review when it is asked to have the Stress-Tester take a look, according to its listing. That review has six parts: the damage in numbers, the feedback loop that grows the damage, a circuit breaker with a trip point, bad-day rules written while calm, the plain honest check first, and who holds the stop.